**What exactly goes in the request to drop old tool results?**

*New to this. I'm on Claude Opus 5.6 and need the actual setup.*

The Claude API feature you want is context editing, which is in beta. Send the request through `client.beta.messages.*` with the beta `context-management-2025-06-27`, and add a `clear_tool_uses_20250919` strategy under `context_management.edits`:

```json
{
  "context_management": {
    "edits": [{"type": "clear_tool_uses_20250919"}]
  }
}
```

Your model choice matters here. Claude Opus 5.6 and Claude Sonnet 5.6 receive no warning before tool results are cleared. Test that the model writes what it needs to memory in time, or list the tool in `exclude_tools` so that its results are kept. Cleared results are removed outright, with no summary left behind.